**Which Claude Tag tasks can't be delegated away from an Owner**

Pairing a Slack workspace with Claude Tag, editing channel name patterns, and changing which channels Claude can search all require the Owner role in the Claude organization. Creating an access bundle, which holds things like a channel's credentials, repositories, and domains, is less restricted, and so is binding a bundle to a scope. Those two jobs can go to an Owner or to someone holding the **Claude Tag Admin** permission, which Owners can delegate on the Enterprise plan.